A developer who wants schema-matching JSON from an Opus model on Claude Platform has seven model IDs to choose from. Four belong to the 4 series: `claude-opus-4-5-20251101`, `claude-opus-4-6`, `claude-opus-4-7` and `claude-opus-4-8`. Three belong to the 5 series: `claude-opus-5`, `claude-opus-5-5` and `claude-opus-5-6`. Each of them supports the stable feature that makes the response follow a JSON schema supplied in the request, known as structured outputs.